Later rounds of a hillclimb loop on a Claude app write their results to directories named `v1/`, `v2/` and onward, placed side by side under one parent for the flow being evaluated. The first eval run needs a home in that same parent. A project that already has a results layout may keep it, but one starting from nothing has its runner write to `.claude/hillclimb/<flow>/baseline/`.